**The life of a connection after an unlink**

Linked billing, a feature of Claude Platform OAuth (a beta service whose endpoints and behavior can change), lets your app send requests that a customer's own Claude organization pays for. Each customer has a user profile in your organization, and a record called a connection ties their organization to that profile. Unlinking ends the connection, and its effects reach requests, credentials, records and people.

*Requests.* New requests that bill the customer typically stop within about 10 seconds, and that timing is the same no matter who did the unlinking. Requests already in progress run to completion, and the customer is billed for them. Billing to the customer stays off until you exchange the code of a new approval.

*Errors.* A request that tries to bill the customer gets `403 user_profile_billing_not_authorized`. If the request carried the customer's access token, the error can be `401 authentication_error` instead. Service doesn't have to end: with `bill_to: "self"`, you can keep serving the customer and pay the cost yourself.

*Credentials and records.* The OAuth tokens that belonged to the connection no longer work, so they can be deleted from your secret store. The user profile survives. It isn't deleted, and its status reads **Unlinked**.

*People.* Whether Anthropic sends a notice depends on where you unlinked. From your back end, through either `auth.claude.com` or the Claude API, an unlink leads Anthropic to email the customer's Admin and Billing members. An unlink in the Claude Console triggers no email. Anthropic doesn't guarantee that an email is sent or delivered, so tell the customer yourself every time you unlink them.